**Q: Will heavy Claude Tag automation eat into the limits for our other Admin API jobs? And does each team's key get its own allowance?**

No to both. The Claude Tag API, which is in beta and available only to Claude Enterprise organizations, gives each organization two budgets: one for reads (`GET`) and one for changes (`POST` and `DELETE`). These two are separate from the organization's other Admin API rate limits, so Claude Tag traffic and your other Admin API jobs are limited apart from each other.

Keys don't get individual allowances. Every key in the organization shares the one read budget and the one change budget. If one team's key drains the change budget, another team's key can receive `429 Too Many Requests` on its next change.